A journalist covering European fintech asks what a company checks first before letting AI act inside its customers' accounts. Qonto gave its order of priorities in Anthropic's case study. Its agents touch real money and real financial data, and Sophie Cornay, Business Unit Manager of Qonto's AI Lab, explained the consequence: "Since we are a financial institution, we need to work with providers that are compliant." She added, "Security is the foundational layer, and then it's about performance." In practice, Qonto accessed Claude through Amazon Bedrock, with compliance with GDPR and the EU AI Act handled at the provider level. Performance came after that foundation and meant how well a model did the agents' actual jobs, such as preparing a transfer or drafting an invoice through Qonto's systems.